**Annotated listing: a minimal TypeScript browser agent**

Anthropic's TypeScript SDK includes a browser toolset class in beta. The Python SDK has it too, and both SDKs also carry a beta computer toolset class for desktops. This listing uses the browser toolset with a provider's driver, the object that operates the browser. `example-browser-provider` and `ExampleBrowser` are invented stand-ins for a real provider's package and class.

```typescript
import Anthropic from "@anthropic-ai/sdk";
import { ExampleBrowser } from "example-browser-provider"; // made-up provider

const client = new Anthropic();
const browser = new ExampleBrowser();
try {
  const runner = client.beta.messages.toolRunner({
    model: "claude-opus-5-6",
    max_tokens: 1024,
    tools: [browser],
    messages: [{ role: "user", content: "Open example.com and tell me its heading." }]
  });
  for await (const message of runner) {
    console.log(message);
  }
} finally {
  await browser.close();
}
```

**`new Anthropic()`** creates a client that calls the Claude API.

**`new ExampleBrowser()`** creates the driver. It comes before `try` so that the `finally` block can refer to it.

**`client.beta.messages.toolRunner(...)`** creates the tool runner, which can run the agentic loop for you.

**`tools: [browser]`** hands over the driver. The array entry is the instance itself. The Python equivalent is `tools=[browser]`.

**`for await (const message of runner)`** iterates over the run's messages and logs each one.

**`await browser.close()`** is the developer's job. The runner never closes a browser or computer toolset, so finishing the loop leaves the driver open. That behavior lets one instance serve several runs: a second `toolRunner` call could be added inside the same `try` block with the same `browser`. Placing the close in `finally` means it runs once the work ends, whether the loop completed or threw.